Each measurement taken on a nonconforming part can be recorded with seven items: characteristic, measured, nominal, tolerance, uom, gage and source_ref. Such entries go in a list named `measurements`, whose behavior is "Degrades" rather than required. Four fields beside it are required: `condition_found`, `is_subjective`, `qty_found` and `uom`. These fields record the finding in a nonconformance report under the NCR contract of the claude-for-manufacturing plugin, published in Anthropic's claude-plugins-official repository.